Not every administrative change on Claude Platform on AWS has to be written as an Admin API request. Someone who needs to update a workspace, create a new one or archive an old one can work in the AWS Console. A user who holds the Admin role has a second option for the same three workspace operations, and that option also supports registering and attaching encryption keys: the Claude Console.